**Tools that live on an internal network**

A manufacturer has an MCP server that exposes its production schedule as tools. The server sits inside the company's private network and has no public address. The developer wants Claude to use it for a factory planning assistant, and her first sketch involves opening an inbound port and forwarding traffic to the machine.

MCP tunnels on Claude Platform offer a route that avoids this step. They connect Claude to MCP servers inside your private network over an outbound-only connection. The connection starts from within the network and goes out, and no inbound ports are open.

For the planning assistant, the schedule server stays where it is on the internal network. The developer drops the port forwarding plan and links Claude to the server through a tunnel.